# Questions and Answers: Credits, License and Contents of AI Fluency for pK-12 Train the Trainer

**Who made this Claude Academy course?**
Anthropic and the American Federation of Teachers (AFT) created AI Fluency for pK-12 Train the Trainer as partners, and it is presented as built by educators, for educators. Anthropic makes Claude and is a frontier AI safety company. The AFT is a union for professionals in three fields: education, healthcare, and public service.

**Who holds the copyright?**
The copyright is dated 2026 and belongs to Anthropic and the American Federation of Teachers.

**Under what license is it released?**
The license is CC BY-NC-SA 4.0.

**Where do the underlying ideas come from?**
The course rests on the AI Fluency Framework, which two professors developed. Prof. Rick Dakan is at Ringling College of Art and Design, and Prof. Joseph Feller is at University College Cork.

**How is the course laid out?**
There are two parts with four lessons in total. Welcome has one lesson, which deals with going from learner to trainer and with what it means to facilitate AI fluency for colleagues. The second part, named pK-12 Train the Trainer Kit, has three lessons. They address using the kit, the slide deck and its facilitator guide, and the learner workbook.

**What does it teach about running the room?**
It explores how to present the 4D Framework (Delegation, Description, Discernment, and Diligence) to a group of teachers. The ground it covers stretches from starting an honest conversation about AI to committing to a real task.